An operations manager at a consultancy wants each analyst's Claude Desktop usage billed to the account that the analyst picks, and he doesn't want to hand out a shared key or write a script that fetches one.

A managed profile for Claude Desktop on 3P covers this. He sets `inferenceProvider` to `anthropic`, which selects the Claude API, and configures neither a static key (`inferenceAnthropicApiKey`) nor a credential helper (`inferenceCredentialHelper`). Users then sign in with Claude Console, and each selects the Console organization that their usage is billed to.

Analysts who had already signed in with Claude Console aren't moved by the profile. Each keeps that sign-in, and the organization chosen then, until the app next asks for a sign-in, which happens about a month after a user signs in. If the profile also sets `forceLoginOrgUUID`, he adds the ID of each allowed Console organization to that key.